Field mappings in a ski resort's log tool were guessed from memory, and half of them come up blank. The developer needs to see what a record of a security sign-off really contains.

In the Claude Platform Compliance API, such a record is a Security posture activity: one element of the `data` array that the Activity Feed returns. A sample:

```json
{
  "id": "activity_01Hq7ZtYc4Vb2NmKx8RsPd3W",
  "type": "org_security_control_attestation_updated",
  "created_at": "2026-10-20T15:04:00.220114Z",
  "organization_id": "org_01JuY4bkwkH1x4PodBJaWmh2",
  "organization_uuid": "91012d09-e48b-438e-a489-1bebfd8fa6f9",
  "actor": {
    "type": "user_actor",
    "email_address": "priya@example.com",
    "user_id": "user_01WxYzAbCdEfGhJkMnPqRsTu",
    "ip_address": "192.0.2.34",
    "user_agent": "Mozilla/5.0..."
  },
  "control": "directory_sync_enabled",
  "action": "attested",
  "status": "accepted_risk"
}
```

The mappings can be rebuilt from it. In this sample, `id` begins with `activity_`, `organization_id` begins with `org_`, and `organization_uuid` sits next to it. `created_at` is a UTC timestamp, and `actor` is a nested object. `control`, `action` and `status` are top-level fields. The sample is not exhaustive, since Security posture activities have more fields and values than it shows.